Claude Managed Agents, Anthropic's suite of composable APIs for building and deploying production-grade agents, is organized around three primary resources: agents, environments, and sessions. An agent is a configuration that bundles a model, a prompt, a set of tools, and the guardrails around them. An environment is the execution context in which the agent runs. It covers the sandbox container, the container's networking rules, and the packages pre-installed in it, and it can be hosted on Anthropic's cloud or on infrastructure the customer controls. A session, the third resource, is a single run.